**Can Claude help me make sense of five interview scorecards before our debrief meeting?**

Yes. Claude Academy has an HR use case for this called interview debrief synthesis, which runs in Claude Cowork and takes about 10 minutes. You give Cowork the interviewers' scorecards, and it produces a debrief brief: a summary of where the panel agreed, where it split, and what still needs to be resolved in the meeting.

The brief is preparation for the discussion. It does not say whether to hire the candidate, because Claude does not make hiring decisions. The hire or no-hire call stays with the panel, who can use the brief to see the evidence laid out before they talk.